**400 error with `*.example.com` in a web search domain filter**

I used the usual glob for subdomains in `blocked_domains` on the Claude API web search tool and got `invalid_request_error`. Are wildcards unsupported?

**Answer:** Wildcards are supported, but only in the path after the domain, never in the domain itself. The rule is the same for `allowed_domains` and `blocked_domains`:

- Valid: `example.com/*` and `example.com/*/articles`
- Invalid: `*.example.com` and `ex*.com`

The API rejects an invalid domain format at request time with a 400 `invalid_request_error`, which is what you hit. Your case needs no wildcard at all: plain `example.com` already includes its subdomains.